Hannah runs releases for a mobile app. Her Anthropic key is already stored safely in GitHub, but the workflow that runs Claude also needs an access token, and she wonders whether that one may sit in the YAML file. The Claude Code Action setup guide says that the rule of keeping values in GitHub secrets applies to all sensitive values, including API keys, access tokens and credentials. Her token therefore goes into a secret and is referenced the way the key is, as in `${{ secrets.ANTHROPIC_API_KEY }}`. The guide adds a second recommendation: always use short-lived tokens when possible. Where Hannah can choose between a long-lasting token and a short-lived one, she picks the short-lived one.